**Q: Which Claude for Manufacturing skill prices a job, and how do I trigger it?**

That is `quote-build`, one of the skills in the Claude for Manufacturing plugin. It produces the quote for a make-to-order job from three things: the intake form, comparable prior jobs and cost history. Every number in the result is traced to where it came from.

You describe the need in ordinary words. The skill's description lists these requests as the ones it is meant for:

- "build the quote"
- "price this job"
- "what should we charge"
- "quote this RFQ"
- "the customer came back on price"

The last phrase covers a customer's counteroffer, which the skill handles by revising the existing quote and preserving what changed and why.